**The two callbacks of `IZoomSDKAudioRawDataDelegate`**

`IZoomSDKAudioRawDataDelegate`, the raw audio interface of the Zoom Windows Meeting SDK, has two audio callbacks. `onOneWayAudioRawDataReceived` delivers one participant's audio along with a `node_id` for that user, but telephone participants are not supported. `onMixedAudioRawDataReceived` delivers the combined meeting audio, matching what is heard in the meeting. The Zoom plugin's raw capture guide overrides them like this:

```cpp
void onOneWayAudioRawDataReceived(AudioRawData* data_, uint32_t node_id) override {
    std::cout << "[AUDIO] Received audio from user: " << node_id << std::endl;
}

void onMixedAudioRawDataReceived(AudioRawData* data_) override {
    SavePCMData(data_);
}
```